A lawyer reading a demand-letter triage should check first any citation tagged `[web search — verify]` or `[model knowledge — verify]`, because web-search citations and those recalled from training data carry higher fabrication risk. Other tags show different origins: `[user provided]` for authorities supplied in the demand, and `[Westlaw]`, `[CourtListener]`, `[Trellis]`, `[Descrybe]` or an MCP tool name for results from a research connector. Claude must tag every citation and must never strip or collapse these labels, under the `/demand-received` skill in the litigation-legal plugin of Anthropic's claude-for-legal repository.